# Decision guide: Should you take AI Fluency for Builders now?

**Does your role match the audience?** AI Fluency for Builders, a Claude Academy course, is written for engineers, product people and makers. It fits someone who wants to work more efficiently and with more impact by collaborating with AI, and who intends to stay responsible for everything between the problem and the shipped solution.

**How deep is your grounding in AI Fluency?** The builder course extends an earlier one, AI Fluency: Framework & Foundations, and it touches the foundational concepts only lightly. For a deeper understanding of those concepts, finish AI Fluency: Framework & Foundations before you begin the builder curriculum.

**Are you unsure what AI can be trusted with?** One lesson, "How AI works," addresses that question. It explains how large language models like Claude are built, which developments made them possible and where they predictably fall short. The purpose is a working mental model of what generative AI can and can't do reliably, which lets you set realistic expectations about what to build with it.

**Do you have something to practice with?** Access to an AI tool is recommended for the hands-on work. The examples are shown in Claude.ai, but any AI assistant will do.

| Your situation | What to do |
|---|---|
| Builder who has finished the foundations course | Start AI Fluency for Builders |
| Builder who wants depth on the basics | Complete AI Fluency: Framework & Foundations first |
| Builder who uses an assistant other than Claude.ai | Practice with that assistant |